**Q: I've been assuming the Pi Security plugin gives Claude just one tool for remediation plans, the fetch one. Is that all there is?**

It has three. Besides `pi_remediation_plan_fetch`, the Pi Security plugin for Claude includes two tools with `package` in their names:

```
pi_remediation_plan_fetch
pi_package_remediation_plan_prepare
pi_package_remediation_plan_fetch
```

So there are two fetch tools, `pi_remediation_plan_fetch` and `pi_package_remediation_plan_fetch`, which differ only by the word `package`. The `prepare` tool exists only in the package form, as `pi_package_remediation_plan_prepare`; the plugin's tool list has no counterpart without `package`.